Reading a draft policy fix, a regulatory counsel at an energy utility wants to know which dates and thresholds she can trust and which still need checking.

The `policy-redraft` skill in the regulatory-legal plugin of Anthropic's claude-for-legal repository makes that visible in the marked-up text. Any effective date, threshold, citation or requirement that came from model knowledge or from something unverified must carry a `[verify]` tag inline in the redraft, not just in the change summary table. The skill also carries provenance tags through from the `policy-diff` output, the earlier step that compares a rule with a policy, and tells Claude not to strip them. Those tags are `[Federal Register]`, `[web search — verify]`, `[model knowledge — verify]` and `[user provided]`. She can scan the redline and see where each item came from.